**`gh pr view` branch lookup in agent view**

`gh pr view` is what Claude Code runs to find a branch's open pull request after Claude checks one out with `gh pr checkout` or pushes to a branch. The match is linked to the session's row in agent view (`claude agents`, research preview). The pull request doesn't have to exist when the push happens. Claude Code repeats the lookup after up to five later `git`, `gh`, `glab`, or `curl` commands run in the same directory, and links the pull request when a retry finds it, including one Claude creates through the GitHub REST API.